The Qualia Connect plugin for Claude lets a user read the documents that their title company shared, message the people on an order, and place new title orders with a title company they work with. Its Claude marketplace listing attaches a condition to the last two actions: messages and orders are shown to the user in full, and they are sent only after the user confirms.